Renée maintains the pipelines for an online bookshop. Her Google sign-in steps are finished, and she now wonders what in the job tells Claude to work through her Google Cloud project, and in which region.

Claude Code for GitLab CI/CD, currently in beta and maintained by GitLab, has an example job named `claude-vertex` for Google Cloud's Agent Platform. It ends with three job variables:

```yaml
variables:
  CLOUD_ML_REGION: "us-east5"
  CLAUDE_CODE_USE_VERTEX: "1"
  ANTHROPIC_VERTEX_PROJECT_ID: "$GCP_PROJECT_ID"
```

`CLAUDE_CODE_USE_VERTEX` is set to `"1"` in this Agent Platform job. `CLOUD_ML_REGION` names the Agent Platform region, with `us-east5` as the example value. `ANTHROPIC_VERTEX_PROJECT_ID` takes its value from `GCP_PROJECT_ID`, the CI/CD variable holding the Google Cloud project ID, so Renée doesn't type the ID into the pipeline file. She adds the block to her job in `.gitlab-ci.yml`.